A consultancy reuses one grant-proposal drafting tool across nonprofit clients. Some clients call Anthropic directly, others go through Google Cloud or Microsoft. The developer plans a single "write quicker" checkbox that behaves identically everywhere.

Fast mode, which raises output tokens per second by up to 2.5x at premium pricing, is offered on four platforms: the Claude API, Claude Models on Google Cloud (Anthropic managed), Claude Models on Google Cloud (Google managed) and Microsoft Foundry. That does not mean every model has it on each one. Its status depends on the model and the platform, and some models also need the `fast-mode-2026-02-01` beta header in Messages API requests.

Before wiring the checkbox for a client, the developer checks two things: whether the chosen model has fast mode on that client's platform, and whether it requires the header. On Microsoft Foundry, requests go to a `-fast` model deployment and omit `speed`.